**Q: Does a `Bash` matcher cover everything the Monitor tool does in Claude Code? I'd like to log Monitor activity after the fact.**

It doesn't cover everything. In Claude Code v2.1.314 or later, a `Bash` matcher on a `PreToolUse` or `PermissionRequest` hook extends to shell commands started through the Monitor tool, but there are two gaps.

First, a hook with a `Bash` matcher doesn't run for a Monitor WebSocket watch. Second, a `PostToolUse` hook with a `Bash` matcher doesn't run for Monitor at all. The second gap affects your plan directly: a logging script attached to `PostToolUse` with `"matcher": "Bash"` will record Bash tool calls and stay silent for Monitor.